**Opus 4.7 limits: how much in, how much out, and can it take pictures?**

Claude Opus 4.7 has a context window of 1M tokens. Its maximum output is 128K tokens, a limit that applies to the synchronous Messages API. A higher output ceiling of 300K tokens exists in beta, but it is on the Message Batches API and requires the `output-300k-2026-03-24` beta header.

As for pictures, Claude Opus 4.7 accepts both text and images as input. Its output is text, so you can send it an image along with a question and receive a written answer.